The rotation sequence for a Claude Tag Bundle credential, through the Claude Tag API (beta, Claude Enterprise organizations only), has three steps:

1. Read the credential and check its hosts and settings, including any token endpoint. Another person might have changed them, and they will apply to the new secret.
2. Send the update that carries the new secret.
3. Let a few minutes pass, and only then revoke the old secret at the outside service.

A Bundle credential is what Claude Tag uses to authenticate Claude's calls to that service from Slack.